**How long does the full end-to-end eval in the Claude Cookbook RAG guide take, and can I tell how it's going while it runs?**

The recorded end-to-end evaluation in the July 2024 Claude Cookbook guide "Retrieval augmented generation" covered 100 questions at roughly 6 seconds each, with Claude 3 Haiku generating answers and Claude 3.5 Sonnet judging them. Along the way it printed running progress lines like this:

```
Processed 20/100 questions. Current Accuracy: 0.6000
```

The guide warns that its evaluations mirror a production evaluation system and can take a while. A full run may also hit rate limits depending on your usage tier. If you are trying to conserve tokens, consider skipping the full end-to-end evaluation.